An orchard irrigation assistant crashes about once a day with a "missing output" error. The failing replies share a pattern: Claude asked for a reading from the farm's own soil-sensor function and, in the same turn, started a script to compute water needs. The script's call is present, but nothing follows it.

Nothing is lost here. The sensor function is a client tool, meaning the application runs it, while the Claude API's code execution tool runs on the server. When Claude calls both together, the API returns the code execution call without its result.

The fix is to stop treating that gap as a failure. The app should run the sensor lookup, send back the `tool_result` block for that client tool, and read the code execution result from a later response. It should not fabricate a `tool_result` for the code execution call, because the API supplies that output itself.